**Claude Sonnet 5.5 and Claude Haiku 5.5: summarizing long conversations**

Claude Sonnet 5.5 and Claude Haiku 5.5 got a new point at which Claude summarizes a long conversation in the Claude tab of Claude Desktop. Version 19.39161.1 (2026-12-17) set it at about 467,000 tokens for third-party (3P) deployments. The stated effect of the change was a lower cost. The release named only these two models, and only the Claude tab.